**Can Anthropic tie usage metrics to a workspace?**

Usage metrics from Claude Desktop on third-party (3P) can be connected by Anthropic to an organization's workspace on certain platforms. An administrator answering this question for a 3P deployment should check which platform the app runs on. The link is possible when the deployment is on Claude Platform on AWS, and also when it is on Claude Models on Google Cloud (Anthropic managed).